**Same long document, 20 different questions, all launched together. Surely one writes the prompt cache and 19 read it?**

All 20 pay full price. On the Claude API a cache entry becomes readable only after the first response begins streaming, so N parallel requests with an identical prefix can't read what the others are still writing.

Stagger the launch in three steps:

1. Send one request.
2. Wait for its first streamed token. The full response isn't needed.
3. Send the remaining N-1, which is 19 in your case.

Those later requests read the entry that the first one just wrote. Put the `cache_control` breakpoint at the end of the shared document so that the varying question falls after it.